Server-managed settings from your organization supply hooks that Claude Code runs in an Anthropic-hosted cloud environment. Some sessions don't receive those settings, Claude Tag sessions among them. A self-hosted environment, which runs on compute your organization operates, adds two more sources. Claude Code also runs the hooks an operator seeded from the runner host's `~/.claude/`, and the hooks in the runner image's managed settings file, provided that file is one of the managed sources Claude Code applies.